**Q: My dev server is running, and I asked Claude Code to look at the page on localhost, but it says it can't fetch it. Which permission do I need to add?**

The refusal comes from the tool itself. WebFetch, which Claude Code uses to look things up on web pages, refuses `localhost`. It also refuses any other hostname without a dot, so an intranet server with a single-word name such as `wiki` is rejected too.

To reach a local or intranet server, ask Claude to use `curl` through the Bash tool, which executes shell commands in your environment. A request like this takes that route:

```text
Use curl through the Bash tool to fetch http://localhost:3000 and tell me what it returns.
```